Resolving vulnerabilities quickly instead of growing a backlog involves two steps: producing a patch and confirming that it arrived. For the patch, you go from a finding into a Claude Code session, where a targeted fix is generated. For the confirmation, Claude compares the findings that are still open with the changed code and marks a finding fixed once its fix has landed. Both steps are features of Claude Security, a beta for Enterprise plans.